**Do I need separate Dockerfiles for `tunnel-gateway` and `tunnel-client` to install our proxy's CA certificate?**

One file serves both, because the base image arrives as a build argument named `IMAGE`. For a Claude Enterprise MCP tunnel behind a TLS-intercepting forward proxy, create this `Dockerfile` in the directory that holds `forward-proxy-ca.crt`, the forward proxy's certificate authority (CA) certificate in PEM format:

```dockerfile
# check=skip=InvalidDefaultArgInFrom
ARG IMAGE
FROM ${IMAGE}
COPY --chmod=644 forward-proxy-ca.crt /etc/ssl/certs/forward-proxy-ca.crt
```

Those four lines are the entire file. At build time, pass the verified digest reference of the published image through `--build-arg IMAGE=...`. Build only the images that your inspection choice needs, since trusting the CA lets the forward proxy read tokens.